`invite_id` is the only path parameter of Get Invite, a beta organization endpoint in the Claude API. It is a string holding the ID of the Invite that you want back. The value replaces the placeholder at the end of the route `GET /v1/organizations/invites/{invite_id}`. For example:

```
GET /v1/organizations/invites/invite_015gWxCN9Hfg2QhZwTK7Mdeu
```